Claude Tag read-only mode doesn't fully lock the access that Claude Tag Bundles give. A Bundle holds things such as instructions, repositories, plugins, credentials, and domains, which people change in claude.ai. With the mode on, an organization owner or a Claude Tag admin can create a Bundle or change what it holds, and some other people can make limited changes. People who can edit a channel can also change what that channel's own Bundle holds. The Claude Tag API is in beta for Claude Enterprise organizations only.